A context window of 1M tokens, up to 128k output tokens, and a prompt caching minimum of 512 tokens describe Claude Opus 5, and those numbers need no adjustment when traffic or a fallback path moves to the newer Fable model. Mid-conversation system messages remain usable after the move, and prefill and sampling parameters stay restricted as before. The Messages API and tool use patterns are shared too. The model that inherits all of this is Claude Fable 5.2, with the ID `claude-fable-5-2`.